# Troubleshooting missing skill features in a Claude Team or Enterprise organization

All of the organization settings below are on the "Policy" tab of **Organization settings > Plugins & skills**.

## Symptom: skills aren't available at all

Look at two toggles: **Cloud code execution and file creation** and **Skills**. Both need to be on before an owner can provision skills. Because skills require code execution to function, disabling code execution makes them unavailable.

## Symptom: nobody can create or upload a personal skill

Users can normally create skills in Claude and upload skill files to their personal list. If both actions are blocked, check whether **User-created skills** is off. That setting is the main switch, and while it is off, users can't create or upload their own skills whatever their role. Owners can still provision skills for the organization. Provisioned skills and Anthropic's built-in skills remain available to enable and use.

## Symptom: one person can't create skills, but colleagues can

On an Enterprise plan with custom roles, having **User-created skills** on is not enough. The person's custom role must also include the **Create skills** capability. Check the role.

## Symptom: the "Publish to org" button is missing

This button is how users submit a skill or plugin to the organization's library. It is hidden from users when **Publishing** is set to "Off." Owners are still able to add skills and plugins to the organization directly in that state.